**Refused when listening on every interface**

Emeka is setting up a lab machine for a workshop and starts the MCP Inspector web client the way he starts most development servers, with `HOST=0.0.0.0`. The Inspector refuses.

Binding all interfaces is refused unless `DANGEROUSLY_BIND_ALL_INTERFACES=true` is also set. The default bind address, `127.0.0.1`, is a security boundary, because the backend spawns processes on the machine.

Emeka needs only the lab network, so he binds one specific non-loopback address. That is allowed with no opt-in, since it is a single deliberate exposure rather than every interface at once:

```bash
HOST=192.168.1.20 npx @modelcontextprotocol/inspector
```

If he really needed every interface, he would have to opt in:

```bash
HOST=0.0.0.0 DANGEROUSLY_BIND_ALL_INTERFACES=true npx @modelcontextprotocol/inspector
```

By default the Inspector also accepts requests only from the loopback origins for its port, a second boundary that he must consider separately.